**We run Claude apps gateway in a container on EC2, and every single Amazon Bedrock request comes back 502. The log says `Could not load credentials from any providers`. Where do I look?**

Look at the instance metadata hop limit. IMDSv2, the EC2 instance metadata service, defaults to a hop limit of 1, which blocks the metadata request when it originates inside a container. Raise the limit to 2:

```bash
aws ec2 modify-instance-metadata-options --instance-id <id> --http-put-response-hop-limit 2
```

You can also set the value in the launch template. Keep in mind that the new limit covers all containers on that instance and can't be confined to the gateway's. For that reason, use ECS task roles where they're available, or make the change on an instance dedicated to the gateway.